**Which endpoint does computer use's data handling status cover?**

*A colleague said the tool is ZDR eligible but not HIPAA eligible. True? And what does the status attach to?*

Your colleague is half right. Claude's computer use tool, which provides screenshot, mouse, and keyboard control of a desktop, is eligible for HIPAA readiness as well as for zero data retention (ZDR). The ZDR eligibility carries restrictions for Covered Models.

Both statuses apply to the Messages API endpoint `/v1/messages` when a request uses the `computer` toolset or tool. That wording covers the `computer_toolset_20260801` toolset and the earlier tool versions. Eligibility doesn't replace supervision: don't use Claude on tasks involving sensitive user information without human oversight.